**Q: I want @claude to turn query results into charts. I'm guessing claude-tag-data-viz is just another bundle of curl scripts calling some charting API?**

That guess is mistaken. The `claude-tag-data-viz` plugin in the `anthropics/claude-tag-plugins` repository ships a Python charting kit instead of curl scripts. It is a helper plugin, and although it uses the same `skills/<name>/` folder layout as the service plugins, its content is different. Its purpose is to compose polished charts from tabular data, and it can produce three kinds of output: PNG, SVG or self-contained interactive HTML.